**More than answer text in a reasoning response**

A parser written only for answer text will miss part of what the Claude API can return once thinking (Claude reasoning through a problem before it answers) is active, for example with `claude-opus-5-5`. The extra content carries summaries and signatures. It can arrive through streaming, and the application is able to pass it back to the API in a later request. Its visible text is no guide to cost, because `usage.output_tokens` includes the complete reasoning and doesn't match what can be seen. This content comes in two forms, called thinking blocks and redacted thinking blocks.